The audit log export is a claude.ai feature that lets owners and primary owners download a CSV of organization events. It is located on the Data and privacy page under **Organization settings**. The export is separate from the Compliance API, which is Anthropic's programmatic interface to an organization's Activity Feed under `/v1/compliance/*`.